**Q: Our site sends `example.com` traffic to `www.example.com` with a 301. I assume the MCP Registry just follows that when it checks our auth file, like a browser would?**

It doesn't. When you run `mcp-publisher login http`, the official MCP Registry (in preview) requires `/.well-known/mcp-registry-auth` to respond with `200 OK`. Redirects are never followed, so any `3xx` status fails verification, including a `301` or `302` to another host or another path. With your setup, the login error can include the Registry's fetch failure, `HTTP 301: failed to fetch key from ...`. Serve `https://example.com/.well-known/mcp-registry-auth` directly, with no redirect on that path, and then run the login command again.